`sdk.getMeetingContext()` and `sdk.getUserContext()` are Zoom Apps SDK calls that the Zoom plugin's Hello World Zoom App makes only when `runningContext`, the field from `sdk.config()` that says where the app runs, is `'inMeeting'` or `'inWebinar'`. From the meeting it displays `meetingTopic`, falling back to `meetingID`; from the user it displays `screenName` and `role`. Under the same condition it adds a button that leads to `sdk.shareApp()`. In any other context it asks the user to open the app during a meeting for full features.

```javascript
if (context === 'inMeeting' || context === 'inWebinar') {
  const meeting = await sdk.getMeetingContext();
  const user = await sdk.getUserContext();
}
```